# Decision Guide: Using a Tier 2 or Tier 3 MCP SDK

A team whose code is in Java, PHP or Kotlin may wonder whether it has to change languages to build with the Model Context Protocol (MCP). All three languages have an official MCP SDK. Official SDKs are grouped into tiers, and in the 2026-07-28 MCP documentation Java is the sole Tier 2 SDK, while PHP and Kotlin are Tier 3. The questions below help settle the choice.

**Does the project need an MCP server?** Every official SDK, in any tier, can create MCP servers that expose tools, resources, and prompts. A PHP team can write a server offering all three in PHP.

**Does the project need an MCP client?** A client is the application that connects to servers, and every official SDK can build one that connects to any MCP server. A Kotlin client is not restricted to servers written in Kotlin, and a Java client is not restricted to Java servers.

**Does the project depend on a particular protocol revision?** This is the question that needs research. A revision is a version of the protocol, and each SDK adopts new revisions on its own schedule. Open the documentation of the Java, PHP or Kotlin SDK and confirm which revisions it supports before committing.

If the SDK for the team's language supports the required revision, the team can build its server or client in that language. If it does not, compare the revisions that the other official SDKs list. For what Tier 2 and Tier 3 mean in detail, consult the MCP SDK Tiering System page.